A ski-resort app is getting a chat assistant for lift times and trail questions. Its developer picked a model by sorting on price alone, and now wonders whether that was the whole decision.

Choosing a Claude model means weighing three things: capabilities, speed, and cost. The guide "Choosing the right model," at https://platform.claude.com/docs/en/about-claude/models/choosing-a-model, covers how to weigh them.

The current lineup shows why a single factor isn't enough. Claude Opus 5.6 (`claude-opus-5-6`), built for long-running agentic coding and knowledge work and the model to start with for most workloads, costs $4 input and $20 output per million tokens with moderate comparative latency. Claude Sonnet 5.6 costs $2 and $10 and is rated fast. Claude Haiku 5.5 starts from $0.10 and $0.50 and is rated fastest. Actual latency depends on prompt length, output length, and thinking effort.